# Briefing: the ICD-10 Codes plugin for Claude

**What it is.** ICD-10 Codes is a plugin listed in the Claude marketplace at claude.com/marketplace/plugins/icd-10-codes. Its listing summarizes it in one line, "Access ICD-10-CM and ICD-10-PCS code sets", and carries an "Add to Claude" link.

**What it gives Claude.** The plugin's ICD-10 Codes Connector opens two code sets to Claude. ICD-10-CM is the set for diagnoses, and ICD-10-PCS is the set for procedures. According to the listing, Claude gets access to both sets in their complete form, and the stated purpose is medical classification and billing.

**The tools.** Nine tools come with the connector. Sorted by the verb that begins each name, they fall into four groups:

| Leading verb | Count | Tool names |
|---|---|---|
| get | 3 | `get_hierarchy`, `get_by_category`, `get_by_body_system` |
| lookup | 1 | `lookup_code` |
| search | 4 | `search_diagnosis_by_code`, `search_diagnosis_by_description`, `search_procedure_by_code`, `search_procedure_by_description` |
| validate | 1 | `validate_code` |

The search group is the largest. Its four names pair a subject, either diagnosis or procedure, with an ending, either `by_code` or `by_description`, and all four combinations are present. The three tools that start with `get` name a hierarchy, a category and a body system. The remaining two, `lookup_code` and `validate_code`, both end in `code` and mention neither diagnoses nor procedures.